**Troubleshooting: MongoDB Atlas with Claude Managed Agents (Python)**

These entries cover the Claude Cookbook fraud-review notebook, published June 22, 2026, which drives Claude Managed Agents through the Anthropic Python SDK's beta surface.

**A warning says no Anthropic credentials were found.** The notebook checks for `ANTHROPIC_API_KEY`, `ANTHROPIC_AUTH_TOKEN` and `ANTHROPIC_PROFILE`, and any of them works. A profile can come from the `ant` CLI's workload-identity federation, for example. The check is soft: with none set, the notebook prints the warning, continues, and leaves the SDK or the `ant` CLI to resolve credentials for `Anthropic()`.

**The SDK logs that the API key shadows profile/federation auto-discovery.** This one-shot notice is expected when `ANTHROPIC_API_KEY` is set, and it is harmless. To quiet it:

```python
import logging
logging.getLogger("anthropic.lib.credentials._auth").setLevel(logging.ERROR)
```

**A custom tool's MongoDB result will not serialize.** Tool results are sent as JSON text, and a raw `ObjectId` is not JSON-serializable. Remove `_id` with a projection, where `notes` is the collection and `flt` the filter:

```python
docs = list(notes.find(flt, {"_id": 0}))
```

**The loop answers a tool call twice, cannot find a call's arguments, or never exits.** Check four things:

1. Each `agent.custom_tool_use` event is stored under `ev.id`, since its `name` and `input` are needed later.
2. Tools run on `session.status_idle` when `ev.stop_reason.type == "requires_action"`, once for each ID in `ev.stop_reason.event_ids`.
3. A set of answered IDs is consulted before responding.
4. The loop breaks on an `end_turn` stop reason and on a `session.status_terminated` event.